**Is the listener idea in Anthropic's email-agent demo only good for labeling mail, or can it do more?**

Labeling is just one use. In the email-agent demo (`anthropics/claude-agent-sdk-demos`), a listener is a TypeScript file that reacts to email events and asks Claude subagents for structured analysis with `context.callAgent()`. The demo lists five use cases, most of them pairing an AI judgment with an action in code:

- **Smart categorization:** AI determines the category, and code applies labels.
- **Sentiment analysis:** AI detects urgency, and code prioritizes.
- **Content extraction:** AI extracts structured data such as invoices and dates.
- **Decision routing:** AI classifies the email, and code forwards it to the right team.
- **Summarization:** AI summarizes threads, and code stores the summaries in a database.